Reviewing a pull request, a junior DevOps engineer named Kwame notices that his colleague chose approval rules for an agent's file tools but left each choice as empty braces. He wonders whether some required values are missing.

Nothing is missing. The file defines an `anthropic_beta_bedrock_agent`, the Anthropic Terraform provider's resource for a Managed Agents agent on Amazon Bedrock. For the `glob`, `grep` and `read` tools, `permission_policy` (which controls whether tool calls are auto-approved or require confirmation) offers three attributes: `always_allow`, `always_ask` and `auto`. The nested schema of each one has no fields of its own, so there is nothing to put inside, and an empty object is the complete value. The provider is in public beta.

```terraform
tools = [{
  agent_toolset_20260401 = {
    configs = [
      { glob = { permission_policy = { always_allow = {} } } },
      { grep = { permission_policy = { auto = {} } } },
      { read = { permission_policy = { always_ask = {} } } },
    ]
  }
}]
```